# Reference: configuration names added in 0.3.340 to 0.3.346

The table lists selected settings and one environment variable that arrived in the Claude Agent SDK for TypeScript across four releases. `Settings` is the SDK's TypeScript type for settings.

| Name | Kind | Added in | Effect and conditions |
|---|---|---|---|
| `lockedEffortLevel` | Managed setting in `Settings` | 0.3.340 | Gives an effort level that people can't change. |
| `CLAUDE_CODE_ENABLE_BG_SHELL_PRESSURE_REAP` | Environment variable | 0.3.340 | When it is set and memory runs critically low, a headless session that is idle stops its background commands. |
| `customHeadersHelper` | Setting | 0.3.341 | Names a command whose JSON output supplies HTTP headers for model requests and for requests to a Claude apps gateway. |
| `permissions.webFetchAllowRulesSkipAsk` | Field in `Settings` | 0.3.345 | The release added it to the type. |
| `sandbox.allowManagedExcludedCommandsOnly` | Field in `Settings` | 0.3.345 | The release added it to the type. |
| `sandbox.allowNewRepositories` | Field in `Settings` | 0.3.346 | On macOS, permits sandboxed commands to clone or create git repositories in the working directory. |

Three conditions in the table are easy to miss. The repository setting is described for macOS. The memory behavior applies to a session that is both headless and idle, and it depends on the variable being set. The effort lock is a managed setting.

Version 0.3.345 also extended a type outside `Settings`. `BaseHookInput`, the base type for the input that hooks receive, gained `model` and `context_window`. Both fields are optional, so hook code should handle their absence.